**When did multiagent orchestration and outcomes become available in Claude Managed Agents, and what header do I need?**

Anthropic announced on May 6, 2026 that both features had reached public beta, describing them as two ways to take on bigger jobs with Claude Managed Agents through the API. Multiagent orchestration lets a lead agent delegate pieces of a job to specialist agents. Outcomes lets a separate grader hold the agent's work to a rubric that you write. Both are available under the standard Managed Agents beta header:

```
managed-agents-2026-04-01
```

The header's value contains 2026-04-01, while the announcement of the two features is dated May 6, 2026.